**Q: We run Claude Code through Bedrock. Can two of my sessions message each other, and where does the answer land if a subagent sends the message?**

They can if both sessions are on the same machine. Claude Code 2.1.248 added cross-session messaging, which uses the `SendMessage` and `ListAgents` tools, between same-machine sessions on Bedrock, Vertex and Foundry. It also made the feature available when telemetry is disabled.

As for replies, when a subagent (a worker inside a session) uses `SendMessage` to contact another session, any reply is delivered to the parent session's conversation, not to the subagent. Version 2.1.248 changed the tool's result so that it notes this.